# Recipe: a shell building block for a Security posture collector

This Bash fragment fetches the first page of Security posture activities from the Claude Compliance API Activity Feed, for loading into a SIEM (security information and event management) system.

**Ingredient.** A Compliance Access Key covering the organization, with `read:org_audit` or `read:compliance_activities`.

```bash
# Set once per run, in UTC (GNU date)
SINCE=$(date -u -d '4 hours ago' +%Y-%m-%dT%H:%M:%SZ)

curl --fail-with-body -sS -G \
  "https://api.anthropic.com/v1/compliance/activities" \
  -H "x-api-key: $ANTHROPIC_COMPLIANCE_ACCESS_KEY" \
  -H "anthropic-version: 2026-10-21" \
  --data-urlencode "activity_types[]=org_security_control_attestation_updated" \
  --data-urlencode "created_at.gte=$SINCE" \
  --data-urlencode "order=asc" \
  --data-urlencode "limit=5000"
```

**Notes on the request.** `SINCE` becomes `created_at.gte`, the lower bound on creation time, in a form such as `2026-10-20T00:00:00Z`. The results arrive oldest first because of `order=asc`. The variable sits outside the request on purpose: the value must be fixed at the start of the run, and later page requests in that run repeat the same filters and `order`. Each `--data-urlencode` supplies the URL encoding.

**What comes back.** Every element of `data` is one activity. Plan SIEM columns around these fields:

| Question | Fields |
|---|---|
| Which record? | `id`, `type` |
| When? | `created_at` |
| Which organization? | `organization_id`, `organization_uuid` |
| Who? | `actor` |
| What changed? | `control`, `action`, `status` |

`actor` is a nested object. For a person who attested to a control, it has `type` set to `user_actor` plus `user_id`, `email_address`, `ip_address` and `user_agent`. Name the columns so that `actor`'s `type` stays distinct from the activity's own `type`.